**Some of my agent's tool calls are slow. Is there a way for it to carry on and still reply to me while they run?**

There is a setting for that on select models. The optional `async_tools` body parameter of `POST /v1/sessions`, the Managed Agents session creation endpoint in the beta Claude API, controls whether the agent can keep working and respond to messages while its tool calls are running. It defaults to disabled, so you have to opt in when you create the session.

Check model support first. If you choose `enabled` and the model does not support async tools, session creation fails with an error.